Asking Claude for a smaller file, such as one region of the genome, is the step to take when a scientific result shows up as text and its file is larger than 10 MB. That 10 MB figure matters for the interactive viewers of Claude Science, which let users explore results beside a chat in Claude on a computer.